**Resources, Tools and Prompts in the Model Context Protocol**

An MCP (Model Context Protocol) server can provide three main types of capabilities. Resources are file-like data that clients can read, such as API responses or file contents. Tools are functions that the LLM can call, and calling them involves user approval. Prompts are pre-written templates that help users accomplish specific tasks. A weather server's `get_forecast` function is an example of the second type, since the language model invokes it to fetch a forecast.